**`/usage` and the usage-credits spend row**

`/usage` is a Claude Code slash command whose display changed in two ways in version 2.1.236. It now shows the usage-credits spend row for Team and Enterprise members. It also shows a capped row at 0% before anything has been spent, so that row is present even when spending has not yet begun.